To send a prospect an email that refers to their own podcast appearances, blog posts or media mentions, that material first has to be found on the public web. A second step generates the message from a tailored prompt that gives instructions on tone and examples of good copy. Yash Tekriwal, Head of Education at Clay, told Anthropic that this two-step process can be carried out with Claude by Clay's AI research agent, Claygent.